**A `v1beta1`-only result during GKE recovery**

`v1beta1` appearing alone in `kubectl api-versions | grep agents.x-k8s.io` splits recovery by environment, when a GKE cluster reached 1.37.2-gke.1325000 before the self-hosted Claude Managed Agents move was finished. An environment whose install still uses `v1alpha1` needs its sandbox chart reinstalled. Every other environment needs just step 6 of the move, a loop that updates owner references in that environment's namespace:

```bash
for object in $(kubectl -n cma get pvc,secrets,pods,services -o jsonpath='{range .items[?(@.metadata.ownerReferences[0].apiVersion=="agents.x-k8s.io/v1alpha1")]}{.kind}/{.metadata.name} {end}'); do
  kubectl -n cma patch "$object" --type=json -p '[{"op":"replace","path":"/metadata/ownerReferences/0/apiVersion","value":"agents.x-k8s.io/v1beta1"}]'
done
```